No sudo is needed to get a shell client for the Claude API onto a Linux, WSL or macOS machine. One line downloads an installer and runs it, leaving the newest release of the Anthropic CLI, `ant`, in place:

```sh
curl -fsSL https://platform.claude.com/install/ant.sh | sh
```

Mac users who already manage their tools with Homebrew have an alternative and can run `brew install anthropics/tap/ant` instead of the script.